Treat `workspace_created_incomplete` as a signal to stop resending. When a Claude Admin API Create Workspace request with your Amazon S3 bucket attached returns this code under Enterprise Frontier Safeguards (beta), the workspace exists, and the request must not go out a second time. That sets it apart from codes such as `authorization_check_unavailable` and `grant_required`, which mean that no workspace was created. Retry logic for workspace creation should exclude this code.